The draft skill in the legal-clinic plugin, part of Anthropic's claude-for-legal GitHub repository, produces a first draft of a common law school clinic document: a motion, letter, petition, declaration or similar paper. It works from practice-area templates, which cover documents such as asylum applications, eviction answers, protective order petitions and demand letters, and it applies jurisdiction-aware formatting. Each draft is explicitly a starting point rather than final work product. The student analyzes and revises it, and the supervising professor reviews it before anything goes anywhere.